**Planning a Rust CLI that lets Claude call a few local functions. Will the SDK run them for me, the way it does in Python?**

It won't. The tool runner, the beta helper that executes tools when Claude calls them and manages the request/response cycle, ships in the Python, TypeScript, C#, Go, Java, PHP and Ruby SDKs. The Rust SDK has no equivalent.

For your CLI, write the manual tool-use loop, in which your own code handles the tool calls, the tool results and the conversation. Any change you want to make to a result before Claude reads it, such as transforming the output or adding `cache_control` for prompt caching, also belongs in that loop, because Rust has no runner to hook into.